Upgrading from Claude Haiku 4.5 to Claude Haiku 5.5 lowers the length a prompt needs for caching from 4,096 tokens to 512. The Sonnet line shows a smaller step: 1,024 tokens on Claude Sonnet 4.6 and Claude Sonnet 5, against 512 on Claude Sonnet 5.5 and Claude Sonnet 5.6. An 800-token prompt is therefore cacheable on Sonnet 5.5 and left uncached on Sonnet 5. In Claude API prompt caching this per-model threshold is called the minimum cacheable prompt length, and Amazon Bedrock's values are documented by Bedrock.